Keeping a Claude Enterprise chat export current by `updated_at` is not enough to catch every tag edit. A user can alter a chat's cost code or another tag without that timestamp necessarily moving. To follow such edits through the Compliance API, read the Activity Feed and look for `claude_chat_tags_updated`. Don't expect this activity when a chat is moved into a project or taken out of one, since those moves don't produce it.